**Q: What's the procedure for refreshing the bundled httpx-aiohttp in the Anthropic SDK for Python?**

The NOTICE.md in `src/anthropic/_vendor/httpx_aiohttp/` gives three instructions. First, re-copy the code from upstream httpx-aiohttp. Second, re-apply any modification listed in the notice that upstream still lacks. Third, record any other edit under the notice's Modifications entry. For the vendored version 0.2.0, that entry lists a provenance header added to each file in 2026 and two changed entries of `AIOHTTP_EXC_MAP` in `transport.py`: `aiohttp.ClientConnectionError` maps to `httpx.ConnectError`, and `aiohttp.ConnectionTimeoutError` maps to `httpx.ConnectTimeout`. Check each of those against the new upstream code to see whether it still has to be re-applied.